**Which programs produce the binder designs**

Two or more generators supply the backbones, and one sequence-design tool, either ProteinMPNN or SolubleMPNN (the LigandMPNN code base), handles sequences. Acceptable generators include BindCraft, BoltzGen, PXDesign, Proteina-Complexa, gradient-guided binder design through ESMFold2 from the ESM cookbook, and RFdiffusion or its successors RFdiffusion3 and RFD4-Proteina. A group may also use a different open de novo binder generator that it trusts. This is the generation toolset required by Binder Gauntlet, the `binder-gauntlet` skill in the `anthropics/life-sciences` repository.